**A shared-channel message in a Slack channel that seems to belong to one workspace**

On Slack Enterprise Grid, Claude may say that a channel is shared across multiple workspaces even though members see it in just one workspace's sidebar. Sidebar placement isn't what settles the matter for Claude Tag. How the channel was created also counts: one made above the workspace level is treated as shared, however ordinary it looks. The thing for an admin to find out is whether the channel was created at the Enterprise Grid organization level.